**Q: A teammate saved a load summary from mcpdo, and its JSON looks different from what my MCP Inspector CLI run writes. Do I have to convert it before using it as a baseline?**

**A:** You don't. `--load-baseline` accepts either JSON shape: the CLI's `{ "result": … }` envelope, or the bare summary that mcpdo and a piped run print. The Inspector reads the file before anything connects, so a bad baseline is caught without touching your server. Two kinds of file are rejected, both exiting `1` with `load_baseline_invalid`: a file that isn't a summary, and a summary from a run that stopped early. Check that your teammate's run finished and wasn't, for instance, interrupted with Ctrl+C.